`for _ in range(MAX_TURNS)` is the outer loop of Anthropic's Python example for the beta browser toolset without the tool runner. With `MAX_TURNS = 10`, it makes at most ten passes, and each pass sends one request to `claude-opus-5-6` with `max_tokens` of 1024. The TypeScript SDK example writes it as `for (let turn = 0; turn < MAX_TURNS; turn++)`.

```python
MAX_TURNS = 10

for _ in range(MAX_TURNS):
    response = client.beta.messages.create(
        model="claude-opus-5-6",
        max_tokens=1024,
        tools=[browser],
        messages=messages,
    )
```